A Claude plugin built from scratch takes its components from what the user shares. Knowledge, judgment calls and repeatable tasks become skills, and data sources become connectors. If the user shares existing documents or examples of deliverables they were happy with, Claude maps them to the relevant parts of the plugin. An example deliverable can be uploaded or pointed to in a connected drive, and Claude picks up its structure, emphasis and formatting directly.